A support engineer, Farah, gets a ticket: since Monday, several sessions that go through the company's self-hosted Agent Proxy for Claude Code have had requests refused, including one that relies on an OAuth sign-in. She learns that an administrator set `SELF_HOSTED_AGENT_PROXY_ACCEPT_INLINE_SECRETS` to `false` in the proxy's environment that morning.

The refusals are expected. With that value, the proxy tells Anthropic, and Anthropic then refuses each request through that proxy that needs any of these:

* A secret saved in the organization's settings
* A header value added by a rule in a bundle
* A token for an OAuth sign-in
* A token made from a saved private key or service account key

Credentials using a secret reference (`secret:<id>`, naming an entry in the proxy's secrets file) still work, so Farah checks each refused request against the four items.